**Same URL, same response, one more field**

An existing Claude Messages API integration can have the server hold its conversation briefly while still calling `POST /v1/messages` and still parsing an ordinary message in reply. Only two additions are needed. The body gains a `thread` field, for example on a later turn:

```json
"thread": {"type": "continue", "previous_message_id": "<previous response id>"}
```

And each request, first to last, carries the beta value `message-threads-2026-08-12`. Together these make a message thread, which is a beta feature.